**Questions and answers: limits on Claude during Claude for Manufacturing onboarding**

The `onboarding` skill sets up the Claude for Manufacturing plugin by interviewing someone at the plant. Its approval gates and reporting rules answer several common questions.

*Does setup read the plant's business data straight away?*
No. The skill forbids pulling business data in Step 1, where systems are named and connectors tested. In Step 2 Claude reads only what the user hands over, and it classifies that material before deep-reading it.

*What if the person answering does not know something?*
Saying "I'd have to ask" ends the question, and Claude is told never to push for a deferred answer.

*How does the plant find out what a missing item costs it?*
The gaps list names every affected skill that the degradation map in `reference/config-profile.md` lists, and the most affected skill alone is not enough. With no CMMS connector for the maintenance system, the entry includes `breakdown-diagnosis` and the maintenance-work-orders-in-progress line in `daily-production-report`, among others.

*Can an API key be pasted into the chat to connect a system?*
It cannot, because the skill never accepts a credential in conversation. API keys and client secrets go into connector settings. After such a paste, Claude is to state plainly that the credential should be rotated since it has touched the transcript, that nothing was done with it, and that Claude's connector settings are where connector auth happens.

*Will the pasted value be echoed back?*
The skill prohibits repeating any part of it, whether in quotation, in code formatting or inside the rotation instruction. The permitted wording is "the token you pasted" or "the secret you pasted." The reply is scanned before sending for any run of eight or more characters from the value and is rewritten if one appears.